Dictation is offered in the Claude mobile apps. The personal data collected while using it is described in the article "What personal data is collected when using dictation on the Claude mobile apps?" A separate article, "Does Claude use my location?", addresses location. Both belong to the Anthropic Privacy Center's Consumers collection, which covers the Claude Free, Pro and Max plans.